Right after a release, a restaurant ordering bot starts failing on every request with status 400 and this text:

```
Schema is too complex for compilation.
```

The release added deeply nested menu options, each with optional toppings, sizes and sides. The developer checks the schema for a typo and finds none.

This message comes from structured outputs on the Claude API, which compiles the JSON schemas in a request and places internal limits on the size of the compiled result. The 400 error signals that the request's schemas, taken together, are more complex than can be efficiently compiled. It concerns their combined complexity, and it can occur even when the request has fewer than the 256 tools with `strict: true` that the explicit limit allows (some limits differ on Claude 5.5 and earlier models). The fix is to reduce the schema's complexity.